Handing off attestation work in claude.ai does not require promoting anyone to Owner or giving away the switch that turns the Security posture page off. Open **Organization settings**, go to Roles settings at claude.ai/admin-settings/roles, and set up a custom role there. On its **Admin permissions** tab, find the **Security posture** row, if your custom roles have one (organizations on a HIPAA-ready Enterprise plan do not), and select **Can manage**. Then assign the role to the member's group. It takes effect for the page only when that member has the **Custom** role type.